A museum's audio-guide generator uses a home-made loop: a cheap model drafts each narration, the code pauses, a stronger model critiques the outline, and the draft restarts. The Claude API advisor tool (beta) replaces that loop. One model, the executor, generates most of the tokens and consults a second model, the advisor, for planning mid-generation.

The two roles are set in different places. The executor is the request's top-level `model`, and the advisor is the `model` field inside the tool definition:

```json
{
  "model": "claude-haiku-4-5",
  "tools": [
    {"type": "advisor_20260301", "name": "advisor", "model": "claude-opus-5-5"}
  ]
}
```

Send it with the `anthropic-beta: advisor-tool-2026-03-01` header. The advisor must be at least as capable as the executor, and only specific pairs are valid. Swapping these two names, so that `claude-haiku-4-5` advises `claude-opus-5-5`, returns `400 invalid_request_error`.